An operations engineer noticed something odd in a Claude Code session. A reply was flagged partway through, another model took over, and a command that had already begun was issued a second time. For steps such as appending to a file, running twice leaves a mess to clean up.

The handover she saw is fallback after a flagged response, and the model that takes over is the fallback model. Claude Code 2.1.359 (January 5, 2027) improved it: the fallback model is told which tool calls had already started. Tool calls are the actions Claude takes, such as running a command or editing a file. With that information the fallback model is less likely to repeat them. The release said "less likely", which is not a guarantee, so she still has reason to look over what ran after a fallback.